**Finding where a Claude Code permission rule is defined**

Tracing a rule back to the `settings.json` file that defines it takes one dialog in Claude Code, which shows all permission rules alongside their origin files and lets you manage them. The rules for the classifier that reviews actions in auto mode are viewable there too, under a tab named **Auto mode**, provided auto mode is available to your session. The command that opens this dialog is:

```
/permissions
```